A controller at a furniture distributor knows her opening and closing balances for customer invoices, stock and supplier bills, but not how much cash moved or how much stock was bought. The working capital roll-forwards in the formula reference of the 3-statement-model skill (model-builder plugin, Anthropic's anthropics/financial-services repository) mark one line in each schedule as a plug, the figure that makes the schedule balance:

```
Accounts Receivable
  Prior AR
  + Revenue (from IS)
  - Cash Collections (plug)
  = Ending AR

Inventory
  Prior Inventory
  + Purchases (plug)
  - COGS (from IS)
  = Ending Inventory

Accounts Payable
  Prior AP
  + Purchases (from Inventory calc)
  - Cash Payments (plug)
  = Ending AP
```

Revenue and cost of goods sold (COGS) come from the income statement (IS). Cash collections plug accounts receivable (AR), purchases plug inventory, and cash payments plug accounts payable (AP). The purchases figure from the inventory calculation feeds the payable schedule, so she works out inventory before payables.